An agent that repairs failing builds runs dozens of tool calls per job: read a file, run the tests, read the log, try again. Its author notices that late in a job the first token of each reply takes longer to arrive and the delay varies more.

In a stateless loop, every turn uploads, validates and tokenizes the whole conversation again. Message threads, in beta on the Claude Messages API, are meant for long multi-turn loops like this one, and for long chats. The server holds the conversation briefly, so requests stay small and time to first token stays lower and steadier as the conversation grows.

To adopt it, he sends the header `message-threads-2026-08-12` on every request, starts the job with `"thread": {"type": "create"}`, and on each later turn sends only the new `tool_result` blocks with `"thread": {"type": "continue", "previous_message_id": "<previous response id>"}`.